A financial-newsletter publisher on Claude Models on Google Cloud (Anthropic managed) sends market summaries to Claude Opus 5.5 and earnings recaps to Claude Opus 5.6, both with `speed: "fast"`. Its capacity spreadsheet gives each model its own allowance and also subtracts the traffic from the standard limits.

Both assumptions need correcting. Fast mode, which produces up to 2.5x higher output tokens per second at premium pricing, has a dedicated rate limit kept separate from standard rate limits. And Claude Opus 5.5 and Claude Opus 5.6 share a single fast mode rate limit on platforms where both have fast mode, so summaries and recaps draw from one pool.

If the publisher moved to Claude Models on Google Cloud (Google managed), the spreadsheet would need another revision, because Google Cloud manages rate limits and quotas on that platform.